**Q: A colleague mentioned a "300k output" header. If I add it to my regular Messages API calls to Claude Sonnet 4.6, do I get longer responses?**

No. The header is `output-300k-2026-03-24`, a beta header, and the higher limit applies to the Message Batches API. A synchronous Messages API request to Claude Sonnet 4.6 has a max output of 128K tokens. Submit the work through the Message Batches API with that beta header, and Claude Sonnet 4.6 supports up to 300K output tokens.

On the Message Batches API, the same header also raises the limit to 300K output tokens for Claude Opus 5.5, Claude Opus 5, Claude Sonnet 5.5, Claude Sonnet 5, Claude Haiku 5.5, Claude Opus 4.8, Claude Opus 4.7 and Claude Opus 4.6. The feature is in beta.